Users of a mechanical-engineering homework helper have a "think harder" button. The first version started a fresh conversation on every press, because the developer assumed that asking for deeper work would make Claude's previous reasoning unusable.

No restart is needed. On the Claude API, preserved thinking decides whether a replayed `thinking` block is still valid through a prefix check: the conversation before the block must be unchanged. Neither `output_config`, effort included, nor the `thinking` configuration itself is part of the prefix compared today.

The button can simply resend the existing history with a different effort in `output_config`, or with an altered `thinking` configuration, and the earlier thinking blocks stay valid. When auditing the app for edits that break the check, the developer can leave these per-turn changes out of the report, bearing in mind that the exclusion reflects today's comparison.